**Before Claude actually uses a Skill, what does it know about it? Is any of the Skill sitting in the prompt already?**

Only the metadata is there. In Agent Skills this is called Level 1: the `name` and `description` from the Skill's YAML frontmatter. Claude always loads that metadata at startup and includes it in the system prompt, at a cost of about 100 tokens per Skill. Until a Skill is triggered, its name and description are the only parts that occupy context, and the instructions and bundled files stay on the filesystem. This lightweight approach is why you can install many Skills without a context penalty.